**Q: We already have IDC Quanta and we already use Claude. I can add the connector right inside Claude, yes? And what about a company that isn't set up that way?**

Yes. Anthropic's October 28, 2026 article on IDC says that IDC Quanta customers who use Claude can add the IDC Quanta connector from within Claude. The connector brings IDC Quanta, IDC's AI-powered technology intelligence platform, into Claude so that answers draw on IDC's forecasts and data. Others have two routes: they can contact IDC or book a demo. For information about Claude for Enterprise, the article points readers to anthropic.com/enterprise.